Office Hours with Boris Cherny is an interview series on claude.com. Its host, Boris Cherny, created Claude Code at Anthropic, and in the series he talks with technical leaders about what is changing for their engineering teams. The conversations range from how those teams build with Claude Code to organization design and the shifting workflows that come with AI. Guests have included leaders from Uber, Salesforce, Shopify, Stripe, Ramp, Spotify and DoorDash.